Progressive disclosure is the way an Agent Skill presents its content to Claude in stages. `SKILL.md` acts as the overview and directs Claude to detailed materials, which are read only as needed. The role resembles that of a table of contents in an onboarding guide. A PDF Skill, for instance, can keep a quick start in `SKILL.md` and point to `forms.md` for form filling and to `reference.md` for advanced features.